**Can Claude Code's /ship open my pull request as a draft, or fill in our PR template?**

For a draft, a pull request from a fork, or your repository's pull request template, you open the pull request yourself and bring in `/ship` afterward. The same route applies wherever `/ship` doesn't push for you. Commit your work on a branch other than the default branch, then push it from your shell:

```bash
git push -u origin <branch>
```

Open the pull request on your code host. Back at the Claude Code prompt, type `/ship` so that Claude reviews the change and then watches the pull request, working on feedback and failing checks. If Claude has already reviewed the change, type `/steward`, which skips the review.